**A served call that waits, and types that are missing**

Two observations in a Claude Managed Agents project trace back to the SDK version. A custom tool call marked `ask` that sits unexecuted is expected on the latest Claude SDK: nothing runs until your code sends `user.tool_confirmation` for it. Missing types for the new permission fields point to an SDK older than that release, so upgrading provides them. The components that do the holding are the session tool runner and the environment worker.